An MCP app widget receives its data by setting a tool-result handler first and connecting afterwards. The handler is given the tool's `content` and parses the first item's text as JSON:

```javascript
const { App } = globalThis.ExtApps;
(async () => {
  const app = new App({ name: "Progress", version: "1.0.0" }, {});
  app.ontoolresult = ({ content }) => {
    const state = JSON.parse(content[0].text);
    // update the display
  };
  await app.connect();
})();
```

All of this sits in a `<script type="module">`, with the `App` class read from `globalThis.ExtApps` and constructed with a name and version. The picker, confirm and progress templates in the `mcp-server-dev` plugin's `build-mcp-app` skill have this sequence in common.